Over a long agent loop on Claude Platform, hundreds of intermediate tool outputs can build up in the history as `tool_result` blocks. They were useful when they arrived, but many are no longer needed and still consume the context window. Starting the conversation over is unnecessary, because the stale blocks can be trimmed from the existing history with context editing.